**Q: Our service configures Anthropic Java SDK tracing through environment variables, but someone also set JVM system properties for it. Which wins?**

The system properties win. In the Anthropic Java SDK, three OpenTelemetry system properties take precedence over the environment variables:

- `anthropic.openTelemetry`
- `anthropic.openTelemetryTracesContentMode`
- `anthropic.openTelemetryTracesMaxContentBytes`

For example, if the environment specifies one content mode and `anthropic.openTelemetryTracesContentMode` specifies another, the system property's value is the one used. When a change to an environment variable seems to have no effect, check whether one of these properties is set. Also confirm that the client is built with `fromEnv()`, because that is the only case in which it reads the environment variables.